Marisol runs IT for a design agency, and her team leads worry that an AI assistant in Slack will start chiming in on every channel. Claude Tag, which brings Claude into Slack, has a built-in boundary: in channels, it responds only where it has been added and addressed.

If that is still too broad, Marisol has admin controls that narrow it. They cover who can invoke Claude Tag, what changes in guest and Slack Connect channels, a version setting per scope, limiting Claude to chosen channels, delegating administration or a single channel's setup, and quieting or removing it. Most of these controls require the Owner role in the Claude organization. One-to-one DMs are a separate surface from channels, so she should consider them on their own.